Green status lights aren't enough for the reviewer at a solar panel monitoring company. She wants proof that every pod linking Claude to the inverter tools has stopped reading the leaked credential.

On a Helm install of an MCP tunnel in Claude Enterprise, gateway pods get the connect token through the `TUNNEL_TOKEN` environment variable. This command prints the Secret that each pod reads:

```bash
kubectl -n mcp-tunnel get pods -l app.kubernetes.io/instance=mcp-tunnel,app.kubernetes.io/component=gateway \
  -o jsonpath='{..env[?(@.name=="TUNNEL_TOKEN")].valueFrom.secretKeyRef.name}'
```

The check applies when the team stores the token itself and has switched `tunnel.connectTokenSecret` to a new Secret. The engineer goes on to delete the old Secret only if the output holds the new name and no other. For an install with another install name, that name replaces `mcp-tunnel`.